`/slack:summarize-channel` and `/slack:channel-digest` are two commands in the Slack plugin for Claude Code that both report on recent channel activity, and they differ in how many channels they cover.

```
/slack:summarize-channel <channel-name>
/slack:channel-digest <channel1, channel2, ...>
```

The first takes one channel name and summarizes recent activity in that Slack channel. The second takes a comma-separated list of channels and returns a digest of recent activity across all of them.